# Archives and Balance Trends compared: two TRES Finance balance reports that look backward

The TRES Finance plugin for Claude Code includes a skill, tres-report-advisor, that recommends which TRES report to export. Its report catalog puts both Asset Balances - Archives and Balance Trends in the Balance Reports category. Column names ending in (T) are token amounts, and those ending in ($) are fiat values.

| | Asset Balances - Archives | Balance Trends |
|---|---|---|
| API type | `ARCHIVED_BALANCES` | `BALANCE_TRENDS` |
| Tabs | Fiat Value Summary, Amount Summary By Application, Amount Summary, raw_data | By Asset, By Wallet, By Platform, By Position, Cost Basis, raw_data |
| raw_data width | 36 columns | 40 columns |
| Reference point | Actual commit snapshots | The previous data collection cycle |

Archives reads history from the snapshots recorded by commits. Its key columns include Commit Time, Historical Balance (T) and ($), Running Balance (T) and ($), Balance State and Unit Price. The report needs a commit to have been completed at or near the target date. Asset Balances with Time Capsule differs on this point, because it reconstructs past balances. The catalog rates Archives best when the exact collected data is needed, as with audit evidence that requires commit-based snapshots or trend analysis across all commit dates.

Balance Trends looks back only one step, comparing the current snapshot with the previous collection cycle. It reuses the pivot tabs of Asset Balances and adds four trend columns: Previous Amount (T), Previous Fiat Value ($), Amount Change (T) and Fiat Value Change ($). The catalog lists its uses as anomaly detection, daily monitoring, price impact analysis that isolates price movement from quantity movement, and board reporting with the comparison built in.